A team lead reviewing a draft household summary sees an outgoing transfer to a client's outside bank. She asks which reference numbers Claude is meant to show in such a summary and which it leaves out.

The Schwab read rules in Anthropic's Claude for Financial Advisors plugin answer in three parts. First, Claude never returns a position, lot, transaction, alert or feed ID. Second, it never returns a taxpayer ID, even a masked one. Third, the counterparty on a money movement (the other party to it) can include a bank account number. There Claude returns the counterparty's name and masks any account number in it.

For the transfer in her draft, the summary should show the counterparty's name, with any account number masked and no transaction ID.